**Decision guide: a paid Claude plan, the Claude Console, or both**

The choice between Anthropic's subscription and its developer platform depends on what you intend to do with Claude. Find the case below that matches your goal.

**You want a better experience chatting with Claude.** Choose a paid Claude plan. Subscribers can reach Claude on the web, desktop, and mobile, and the subscription is designed to enhance chat.

**You want to build an application or an integration on Claude models.** Use the Claude Console, Anthropic's developer platform. It is where you get API keys for the Claude API.

**You want enhanced chat and also want to build.** Two separate steps are required. Sign up for a paid Claude plan, and set up Console access for API usage as well. Completing the first step does not replace the second.

| Goal | What to set up |
|---|---|
| Better chat on web, desktop, or mobile | A paid Claude plan |
| API keys for an application or integration | Claude Console access |
| Enhanced chat features and API access | A paid Claude plan, plus Console access set up separately |

**A point to weigh if you need both.** Claude API usage is billed separately from paid Claude plans. However, the Claude Max, Ultra, and Team plans come with monthly credits for the Claude API, which is relevant if you are picking a plan and also expect to use the API.